A frontend for an anthropics/commerce-agents agent learns about changes through typed events. After a cart write it receives the entire cart as `cart_update`; after a change record moves it receives that record as `change_update`. An enriched component arrives as `ui`, or as `ui_partial` while the call producing it is still streaming. Unknown types are ignored by the host, and each event is framed by `to_sse`. The full list of events is the docstring of `commerce_common/streaming.py`.